Summarization (83%), contract clause identification (63%) and transcription (53%) were the leading ways that legal departments used generative AI, with summarization ahead of the other two. The ranking is a finding of the 2026 General Counsel Report by FTI Consulting and Relativity, and Anthropic repeats it in the foreword to "Claude for the legal industry," its guide to Claude for legal teams and law firms.